Printing an answer as it arrives and then reporting which Claude model produced it takes three steps in Python under client-side fallback (beta). Enter the conversation state and the stream together, loop over the text, and fetch the final message. Some refusals aren't retried while streaming, so inspect that message's stop reason too. The model name comes from `final.model`, after `stream.get_final_message()`.

```python
from anthropic import Anthropic, BetaFallbackState, BetaRefusalFallbackMiddleware

client = Anthropic(middleware=[BetaRefusalFallbackMiddleware([{"model": "claude-opus-4-8"}])])
chat = BetaFallbackState()
question = [{"role": "user", "content": "How does input validation stop XSS?"}]

with (
    chat,
    client.beta.messages.stream(
        model="claude-opus-5-5", max_tokens=1024, messages=question
    ) as stream,
):
    for piece in stream.text_stream:
        print(piece, end="", flush=True)
    final = stream.get_final_message()
print("\nAnswered by", final.model)
```